**Q: I'm writing onboarding notes for our media buyers and want the exact skill names from the PaidSync TikTok plugin for Claude. What are they called?**

TikTok Ads Skills by PaidSync.ai contains six skills, and every name starts with `tiktok-`:

- `tiktok-account-audit` audits a TikTok Ads Manager account.
- `tiktok-campaign-build` plans a campaign from a short brief.
- `tiktok-creative-fatigue` finds ads that are wearing out.
- `tiktok-pixel-events-check` checks whether TikTok hears about the sales and leads an account optimises for.
- `tiktok-results-recap` writes a plain recap of results.
- `tiktok-wasted-spend` finds spend that is not paying back.

Those six identifiers are the full set of skills in the plugin.